**A teammate's pull request adds `{"type": "tool_search_tool_bm25_20251119"}` to our Claude API request, but I've also seen a "regex" version. Are these two separate things, and what goes in `name`?**

They are the two variants of the tool search tool, which lets Claude find tools in a large catalog and load them on demand. Each variant is an entry in the `tools` array with its own `type` and a matching `name`:

```json
{ "type": "tool_search_tool_regex_20251119", "name": "tool_search_tool_regex" }
```

```json
{ "type": "tool_search_tool_bm25_20251119", "name": "tool_search_tool_bm25" }
```

Your teammate's entry is the BM25 one, so its name is `tool_search_tool_bm25`. With BM25, Claude searches in natural language, and with regex it builds patterns. Both variants are available on Claude 4.5 and later models.